**Can I do the Modal setup for the hosting cookbook entirely from notebook cells?**

First time using Modal. I'm working through tier 2 of the Claude Cookbook recipe "Hosting your agent" and want to know what has to happen before deploying, including how my Anthropic key gets there.

**Answer:** The one-time setup belongs in a terminal, because `modal setup` opens a browser and cannot run from a notebook cell:

```bash
pip install modal
modal setup
```

Next, create the secret that carries your key. This command reads the value from `hosting/.env`:

```bash
modal secret create anthropic ANTHROPIC_API_KEY="$(grep ANTHROPIC_API_KEY hosting/.env | cut -d= -f2)"
```

The secret is named `anthropic`, and Modal injects it into the Claude Agent SDK container as the `ANTHROPIC_API_KEY` environment variable. The deploy script looks it up with `modal.Secret.from_name("anthropic")`. Unlike `modal setup`, this second step runs fine in a `%%bash` cell.